**Q: Claude ranked first in every one of Semgrep's evals, didn't it?**

Not quite. Anthropic's case study on Semgrep says Claude was a top-performing model, specified as top 3, across every single one of Semgrep's task-specific evals. It calls Claude unique in that respect, so the distinction is consistency across all the tasks rather than first place in each. Semgrep runs these evaluations to find the best large language model for each security task, from filtering false positives to generating remediation guidance, and it uses a variety of models. The top-3 statement refers to Claude without giving a version; the only Claude version named in the case study is Claude 3.7 Sonnet.